**`#remove_tools` (Anthropic Ruby SDK, beta tool runner)**

`#remove_tools` takes one or more tools, or their names, and removes them mid-conversation from the Anthropic Ruby SDK's beta tool runner. It needs `betas: ["inline-tools-2026-09-15"]`. A removed tool stops being run straight away, so a call that the model already made to it in the message you are handling gets the "not found" error result. The tool stays removed until it is passed to `#add_tools` again. For a server tool, removal only tells the model.

```ruby
runner.remove_tools("find_free_slots")
```